Ibrahim is on call when a pipeline stops obtaining Anthropic access tokens. He suspects that someone retired its rule, and he wants to see who and when.

The read-only attributes of `anthropic_federation_rule`, the Anthropic Terraform provider's (public beta) resource for binding an external OIDC identity to Anthropic, give him a place to look. If `archived_at` is set, the rule is archived and rejects token exchange. The `archived_by_actor_id` attribute holds the tagged ID of the actor that archived it, in `user_` or `svac_` form.

Other read-only attributes fill in the history. The fields `created_by_actor_id` and `updated_by_actor_id` use the same `user_`/`svac_` tags, while `created_at` and `updated_at` record when the rule was created and last updated. Ibrahim can also check `id`, `workspace_ids` and `issuer_name`, the issuer's display name at read time.